The inheritance chain of Claude Tag settings determines where a Slack channel gets its values for Claude. By default, a channel draws on its workspace and on the organization's Slack defaults, which an organization owner configures in claude.ai. A value changed on a workspace therefore reaches each channel that hasn't set its own value. Instructions work differently, because a channel adds its instructions to the workspace's. Channel and workspace values can be changed with the Claude Tag API, a beta available only to Claude Enterprise organizations.